**Q: I've set up customer-managed keys for Anthropic Workspaces before, and now I'm doing it on Claude Platform on AWS. Does key validation work differently there?**

It does, according to the Anthropic Terraform provider's reference for `anthropic_beta_workspaces`. Outside Claude Platform on AWS, the required configuration for a customer-managed encryption key (CMEK) includes a separate value used during key validation, which the CMEK integration guide covers.

Claude Platform on AWS has no separate validation value. Your organization's own key is validated against the Workspace's own `compartment_id`, the identifier of its encryption compartment, at the moment the key is attached. Order therefore matters: if your key policy uses the compartment condition, add the Workspace's `compartment_id` to it before attaching the key.